Having written handlers for each of its own functions, the developer of a vinyl record collector's app sits down to write one for web search as well, so that Claude can look up pressing details. It is unclear what the handler should execute or send back.

For web search, no handler is needed. Web search is a server tool in the Claude API. Client tools are run by the developer's code, but Claude runs a server tool internally and works the results directly into its response, without extra user interaction.

Errors take the same route. If the search hits a network issue, the API returns the error inside that tool's result block, and the app sends no `is_error` result.

One case needs care. When a response holds a client `tool_use` block and a `server_tool_use` block with no result block, the server call is unfinished and its result arrives in a later response.